An operations analyst at a publishing house is laying out an inventory spreadsheet of the company's environments and needs to know which columns she can fill automatically from Terraform. The answer is in the shape of `items`, the read-only list returned by the Anthropic Terraform provider's `anthropic_beta_environments` data source.

Each entry has nine read-only attributes: `id`, `name`, `description`, `metadata`, `scope`, `config`, `created_at`, `updated_at` and `archived_at`. Seven of them are strings. `metadata` is a Map of String, and `config` is a nested object describing either an Anthropic Cloud or a self-hosted environment. Her engineer can pick out the columns she wants:

```hcl
output "inventory" {
  value = [for e in data.anthropic_beta_environments.all.items : {
    id         = e.id
    name       = e.name
    scope      = e.scope
    created_at = e.created_at
  }]
}
```